**Q: Checking something: if an old project drops out of CLAUDE.md in the productivity plugin, the details are still saved somewhere, yes?**

Yes, they are kept. The memory-management skill in Anthropic's productivity plugin handles historical or stale information differently in its two tiers. Such information is removed from `CLAUDE.md`, the short working-memory file for frequent contacts, common terms and active projects. It is kept in the `memory/` directory, the full storage, rather than deleted.

A completed project therefore leaves the active list in `CLAUDE.md` while its entry in `memory/glossary.md` and its file under `memory/projects/` remain available for later lookups.